**Safe to skip a `tool_use` block that matches none of my handlers?** *I figured ignoring it was harmless.*

Skipping it leaves that call without a result. Anthropic's async tool loop tutorial for the Claude Messages API answers it with a failure instead. Its Python loop matches on `call.name`, handles `run_tests`, `list_packages` and `wait`, and ends with a default branch:

```python
case _:
    first_results.append(
        {
            "type": "tool_result",
            "tool_use_id": call.id,
            "content": f"Unknown tool: {call.name}",
            "status": "failed",
        }
    )
```

The content names the unrecognized tool, and `"status": "failed"` marks the outcome. This result joins `first_results`, the list of answers to the response's calls, and goes out in the same `user` message as the others while the loop continues.